**I'm new to sales and need a list of companies that match our target customer. Can the Crustdata plugin for Claude narrow things down that finely?**

It can. For prospecting, the Crustdata plugin for Claude builds lead lists of companies and decision-makers that fit your ideal customer profile, meaning the description of the kind of customer you want to reach. Its Claude marketplace listing says there are 150+ filters for this, and it names job title, seniority, industry, location, headcount, funding and technologies among them. The plugin can also count how many matches a set of criteria returns, which lets you size your market.